**Marking a user profile to resolve a missing EFS status**

Marking a user profile is the fix on Claude Platform when a customer's Enterprise Frontier Safeguards (EFS) status is empty, no mark exists, and you found the customer eligible. Create the customer's profile and mark it. One kind of profile must stay unmarked: a user profile for your whole application. When a customer is marked and `programs.efs` (`Programs.Efs` in C# and Go) remains `null`, ask your Anthropic account team.